Mateo's laptop shut down overnight while Claude was partway through an analysis problem, and he wonders whether the hours of progress are gone.

The `/math-proof:solo` skill of the math-proof plugin can resume. Mateo runs the same command with the same run directory, DIR. If `DIR/notes.md` already exists, Claude is to check that `DIR/problem.md` matches the problem given, ignoring differences in whitespace and line endings. When it matches and the work is unfinished, Claude continues from the last point recorded rather than starting over; reasoning that was never written down is lost.

Two cases end the run instead. If the directory holds a different problem, Claude says so and stops. If the notes and `proof.md` record the solution as complete, Claude says where `proof.md` is and stops. Both times it points out that `DIR=<another directory>` starts fresh.